**Creating a new Zoom webinar through the REST API**

To create a webinar programmatically in Zoom, the request is addressed by user and carries no webinar ID in its path. The caller places a user ID in the URL and sends a `POST` to the `webinars` path beneath that user. The REST API webinars reference in the Zoom plugin for Claude, a partner-built plugin in anthropics/knowledge-work-plugins, gives the call under the heading "Create Webinar":

```bash
POST /users/{userId}/webinars
```